Rania leads a small backend team that writes most of its code in Claude Code. Security problems in that code and in its third-party packages tend to surface late, during review, and she wants checks to happen while the code is being written. Browsing the Claude plugin marketplace, she finds Cortex AppSec (Palo Alto Networks), a plugin for Claude Code.

Its listing describes the purpose in one sentence: "Shift security left in Claude Code with real-time SAST guardrails and supply chain package risk enrichment powered by Cortex AppSec." Shifting left means moving security work earlier in development, and SAST stands for static application security testing. The two capabilities that the listing claims match her two worries: real-time guardrails for the code, and risk enrichment for supply chain packages. To get the plugin, she uses the "Add to Claude" link on the listing.